The makers of a language-tutoring chatbot on the Claude API use a second model to mark each tutor reply as good or bad. A developer feeds the same saved reply to that marker twice and gets a pass, then a fail.

The marking model is called the judge, and this one is non-deterministic: identical input does not always produce the same grade. In an eval audit, a non-deterministic judge belongs among the high-severity flaws, those likely to make the numbers actively misleading. A gap between two tutor prompts could come from the judge's variation and have nothing to do with the prompts.

The developer therefore places the finding at the front of the report, before issues that only add noise or limit generality without flipping conclusions. He cites the case ID and both grades as evidence, explains why it might matter, and proposes one concrete change for the owner to consider.